**Progress updates are optional and can be blank**

Progress updates (Claude API beta) are `thinking` blocks in which supported models, Claude Fable 5 among them, leave a note before a tool call. Rendering code has three rules to respect. The count ahead of any one tool call never exceeds 1. Claude is free to skip the update for any call. And a block that does arrive may be empty no matter which thinking `display` value was set, in which case the client shows nothing for it.